**Q: I assume that in the Clinical Trial Forecast skill, any number the checker can't verify just gets thrown out of the synthesis. Is that how it works?**

No, it is kept and marked. In this skill from Anthropic's anthropics/life-sciences repository, each research answer file ends with a "Number check" section written by an independent checker. The integrator prompt, which guides the agent that merges new answers into a report section's synthesis, treats the checker's verdicts differently. Where the check says unverifiable, the agent carries the number with a "(unverified)" mark. Where it says CORRECTED, the agent uses the corrected value and drops or flags the original. So dropping applies to an original value that was corrected. The agent is also told to keep the primary citation for every number.